A developer has built a coding assistant into an internal editor and given Claude a file-editing tool. The "Improve" button sends a polite question, and users complain that they get advice while the file stays untouched. The button's prompt reads:

```text
Can you suggest some changes to improve this function?
```

The latest Claude models, including Claude 4.6 and later, are trained for precise instruction following. Asked for suggestions, they will sometimes provide just that, even when an edit was intended. They benefit from explicit direction to act and to use specific tools. Rewording the button's prompt as a command gets Claude to make the change:

```text
Change this function to improve its performance.
```

The same form works for a larger task, such as a set of edits that the user has already described:

```text
Make these edits to the authentication flow.
```